**The OpenSSH Client optional feature**

**OpenSSH Client** is the Windows optional feature to add when a device has no OpenSSH client that Claude Desktop can use for SSH remote sessions. Add the feature and install pending Windows updates, or install Microsoft's newer build instead. Then check the version again (9.4 or later) and have the user quit and reopen Claude Desktop. To move hosts that the device already uses to the new client, set `sshTransport` to `system-openssh`.